"Introduction to agent skills" is a Claude Academy course that explains the basics of skills in Claude Code: what skills are, where they live, and how Claude Code matches them to requests. Matching matters because a skill is written guidance that Claude Code reads automatically when a request matches it.